# Before and after: rewriting the first message of a coding session

Two developers give Claude Sonnet 5 the same job through a coding assistant.

**Before: the task arrives in pieces.**

```text
Turn 1: The export is slow, can you look?
Turn 2: I meant the CSV export, not PDF.
Turn 3: Don't change the column order.
Turn 4: Also no new dependencies.
```

**After: the task arrives whole.**

```text
Speed up the CSV export. Users with large accounts give up before it finishes, so the aim is a shorter wait. Keep the column order unchanged, add no new dependencies, and leave the PDF export alone.
```

The second version states the task, the intent behind it and the relevant constraints in the first human turn. With Claude Sonnet 5, a clear, accurate and well-specified description given upfront can help maximize autonomy and intelligence, and it keeps down the extra tokens spent after user turns. The first version shows the opposite pattern. A vague request that is completed gradually across several turns tends to reduce token efficiency, and sometimes performance as well.

The two sessions resemble two kinds of product. An autonomous, asynchronous coding agent receives a single user turn. An interactive, synchronous agent exchanges multiple turns with its user. Token usage and behavior on Claude Sonnet 5 can differ between the two.

A product team that wants both performance and token efficiency from Claude Sonnet 5 has three things to adjust:

1. Set the effort parameter, which trades intelligence against token spend, to `xhigh` or `high`.
2. Add autonomous features, for example an auto mode.
3. Reduce how many human interactions the product requires.

The third item makes the opening message more important, because a user who intervenes less often needs to supply the task, intent and constraints at the start.